`terraform state rm` is the right response to `Cannot tell whether the resource exists` only when the resource is gone. The Anthropic Terraform provider raises that error on Claude Managed Agents on Amazon Bedrock (`platform = "bedrock"`) and leaves the resource in state. The normal recovery is to check `aws_region` and `workspace_id` in the provider block and then run the command again.